An nginx proxy that puts the signature endpoint on the same origin as the frontend is the fix that the Zoom plugin's Video SDK web reference marks as recommended for a CORS (cross-origin) error on that endpoint. The reference, kept in anthropics/knowledge-work-plugins, lists two further solutions for Zoom Video SDK apps: configuring CORS on the backend with explicit origins, and ensuring that the frontend and backend both use HTTPS.